A brewery-planning app asks Claude to kick off a slow fermentation simulation and discuss the outcome. It is set up as an async tool, so the call can keep running after Claude's response ends. Users see the conversation close before any numbers appear, and the developer wonders whether switching from her simple loop to the SDK tool runner would cure it.

It would not. On the Claude API, neither the basic manual `tool_use` loop nor the tool runner supports async tools. The basic loop keeps going only while `stop_reason`, the field stating why Claude stopped, equals `tool_use`. It exits at the first response with any other value, such as `end_turn`, and the simulation can still be in progress at that moment. The app needs a dedicated async tool loop, one that sends the call's result to Claude when it is ready.